Working out the exact credit cost of a model and its params over QuickDesign's MCP server is the job of `quickdesign_calculate_cost`, while `quickdesign_models` shows which AI models are active, along with categories and cost shape. Saved designs are listed by `quickdesign_design_list`, and a Brand DNA scrape, which collects colors, fonts and logo, is done by `quickdesign_brand_scrape`. None of the four costs anything, and the quickdesign skill's MCP tool table labels each "(Phase 2)".